**Q: Quick check against prod from `ant`, then straight back to dev work. Flag or env var?**

Either one selects a profile (a named, saved login) for a single command in Anthropic's `ant` CLI, with no need to switch the default:

```sh
ant --profile prod models list
ANTHROPIC_PROFILE=prod ant models list
```

They differ when `ANTHROPIC_API_KEY` or `ANTHROPIC_AUTH_TOKEN` is exported in your shell. From `ant` 2.17.0, a profile passed with `--profile` wins over those variables, while a profile named in `ANTHROPIC_PROFILE` is still overridden by them. Before 2.17.0, the exported variables override both forms. To change the default for all later commands, use `ant profile activate <name>`.